**A portal step you can't take back on your own**

One choice on the way to offering customers zero data retention (ZDR) through Claude Platform has no self-service undo. If it comes up while you are in the Verification Portal for the **Platform Zero Data Retention terms**, hold off and talk to your Anthropic account team first. The choice in question is the portal's offer to link your organization to another organization.